A student making a flashcard app for iOS 27 has pieced together Swift snippets for calling Claude through Apple's session API, but would rather start from a working project she can launch. She also wants to read how the integration behaves internally and check whether others have hit her problem.

All three needs are met in one place. Claude for Foundation Models, the beta Swift package that exposes Claude as a server-side model in Apple's Foundation Models framework, lives in the `ClaudeForFoundationModels` GitHub repository at https://github.com/anthropics/ClaudeForFoundationModels. It contains:

- the package's source
- the runnable example
- the issue tracker

Working with the package requires Xcode 27 (beta) and one of the OS 27 betas. To develop without App Attest, which doesn't work in the Simulator, she needs a Developer API key scoped to one workspace from the Claude Console.